**How do I tell which repository my Claude Code telemetry came from?**

*We collect OpenTelemetry data from Claude Code across many repos, and I'd like to break the metrics down by repository.*

Use the `OTEL_METRICS_INCLUDE_REPOSITORY` environment variable, which Claude Code 2.1.269 added on September 11, 2026. It tags OpenTelemetry metrics and events with `vcs.*` repository attributes, which gives you something to group or filter by.

A second variable matters for commits. Commit events get `vcs.ref.head.*` attributes with `OTEL_LOG_TOOL_DETAILS`. If your breakdown only needs the repository, `OTEL_METRICS_INCLUDE_REPOSITORY` is the one to set. If you also want the `vcs.ref.head.*` attributes on commit events, bring in `OTEL_LOG_TOOL_DETAILS` as well.